**Q: Why does tres-import-contacts open CSVs as `utf-8-sig`?**

Because of Excel. When Excel saves a CSV, it adds a byte-order mark (BOM) at the start of the file. The tres-import-contacts skill, part of the TRES Finance plugin for Claude Code, reads CSV files with Python's built-in `csv` module and opens them with `encoding='utf-8-sig'` to handle that mark. Without this encoding, the first header may come through as `\ufeffContact Name`. The skill locates its columns by header name, so a header carrying the stray BOM character won't match Contact Name.